Claude for Manufacturing has no fallback CAD backend. Fusion is the one CAD tool the plugin reaches today, and its adapter reference, `cad-adapter.md`, states that no connector currently reaches SolidWorks, Creo, NX or Inventor. A plant that uses any of those four systems runs the plugin's paths that need no CAD.